Why would a short reply from the Claude API be billed for many more output tokens than its text seems to hold? With thinking active, the bill includes all of Claude's reasoning, not only the text that appears. Progress updates add to it as well, each at full length, and they sit outside the `thinking_tokens` figure in `output_tokens_details`. The number that gathers these together and determines the charge for the response is `usage.output_tokens`.